**Q: What files or integrations do I need to set up before trying the "Build a custom bucket list" example on Claude Academy?**

None. "Build a custom bucket list" needs no uploads and no external tools. It is a personal-use example from Claude Academy that you do in Claude, and it takes about 15 minutes. You describe a goal system, in this case a browsable collection of life experiences that you can save to your own list, and Claude turns that description into a working interactive tool within the conversation. The only input you have to supply is a written description of what the app should do and how it should look and feel.